**`onNotificationServiceStatus` and the `WIN32` guard**

`onNotificationServiceStatus` is the method that the Zoom plugin's Windows build-errors guide, in Anthropic's knowledge-work-plugins repository, uses to show a fix for compiler error C3668 (an `override` method that overrides no base class method). Declared without a guard, the override will fail if `WIN32` is not defined. The guide's remedy is to mirror the Zoom Windows SDK's own conditional compilation by wrapping the declaration in the same preprocessor check.

```cpp
// Wrong: will fail if WIN32 is not defined
void onNotificationServiceStatus(...) override;

// Correct: match the SDK's conditional compilation
#if defined(WIN32)
void onNotificationServiceStatus(...) override;
#endif
```